A human resources lead finds that experienced staff still research everything by hand and wonders how to change that and recognize those who adapt first. TAMKO CEO David Humphreys addressed both in his interview with Anthropic. He said the hardest habit to change is how people were taught to look things up, the card catalog method of finding books, taking notes and writing an outline. With AI, he said, that work goes to an intern who is told where to look, and the bigger shift is letting AI tell you what to do instead of assuming you already know. On rewards, he took an assistant general manager who was part of the Columbus plant's breakthrough out of the plant and made him TAMKO's AI evangelist, leading its AI Operations Task Force plant by plant.